Choosing the "best" LLM is rarely straightforward, because speed, capability and cost trade off against one another. A Model Context Protocol server that asks the client to sample a model can therefore describe what matters for its use case: an array of `ModelHint` objects in `hints`, plus the numbers `costPriority`, `speedPriority` and `intelligencePriority`. None of the four is required. Together they form `ModelPreferences`, an MCP type that version 2026-07-28 still specifies but has deprecated.